Specs is the capability of the Craft.io integration for Claude that deals with PRDs, or product requirements documents. According to the Craft.io listing in the Claude marketplace, it drafts PRDs and breaks them into user stories. The listing says this is done with full awareness of the user's feedback, their OKRs (objectives and key results) and the work items that already exist in Craft.io, a product management platform.